A developer building a newsroom chat assistant watches editors paste a link and type "Summarize this article." Her backend spots the link with a regular expression, downloads the page itself and stuffs the text into the prompt. She would like to retire that scraper.

The web fetch tool on the Claude API covers this case. It is a server tool, meaning the API retrieves the page during the request and inserts the content into the conversation. Claude fetches when a request points at a specific page or document, and a URL in the conversation or in a previous tool result is such a pointer. An editor's "Summarize this article:" followed by a link therefore triggers a fetch. She adds this entry to `tools` in her Messages API request and passes the message through unchanged:

```json
{"type": "web_fetch_20250910", "name": "web_fetch"}
```